**Are spend limits in the Claude Enterprise Admin API still a beta thing? I don't want to build on something that hasn't shipped properly.**

No, the beta period is over. The spend limit features of the Claude Enterprise Admin API were previously in public beta and are now generally available. With them, admins of a Claude Enterprise organization can set spend limits for members and can approve or deny members' requests for higher limits, all through the API. If you last looked at these features while they carried the public beta label, that status is out of date: Anthropic's Claude changelog lists them as generally available for the Enterprise account type.